**All I have is a `sesn_` ID from a Managed Agents run. Can I get from that to a file on my own disk?**

Yes, in two beta calls with the Claude PHP SDK. First list the session's files with `$client->beta->files->list()`, passing the session ID as `scopeID` and `managed-agents-2026-04-01` in `betas`. Then download one by its file ID and write the content out:

```php
$files = $client->beta->files->list(
    scopeID: 'sesn_abc123',
    betas: ['managed-agents-2026-04-01'],
);
$content = $client->beta->files->download($files->data[0]->id);
file_put_contents('output.txt', $content);
```

The session ID is used only for the listing. `download()` takes a file ID from `$files->data`, and this example picks the first entry. Replace `sesn_abc123` with your Claude Managed Agents session ID.